Kenji's company uses Claude Platform on AWS. He needs to retrieve a file that a tool generated, but the snippet a friend sent him targets `api.anthropic.com` with a bearer key, while Kenji has AWS credentials.

On Claude Platform on AWS, the Download File request goes to a regional AWS host, is signed with AWS SigV4 (Signature Version 4), and names the workspace in a header:

```bash
curl https://aws-external-anthropic.$AWS_REGION.api.aws/v1/files/$FILE_ID/content \
    -H 'anthropic-version: 2026-10-21' \
    --aws-sigv4 "aws:amz:$AWS_REGION:aws-external-anthropic" \
    --user "$AWS_ACCESS_KEY_ID:$AWS_SECRET_ACCESS_KEY" \
    -H "x-amz-security-token: $AWS_SESSION_TOKEN" \
    -H "anthropic-workspace-id: $ANTHROPIC_AWS_WORKSPACE_ID"
```

The region appears twice, in the host name and in the `--aws-sigv4` value. The `--user` option carries the access key ID and secret key, `x-amz-security-token` carries the session token, and `anthropic-workspace-id` identifies the workspace. As with any Download File call, only tool-generated files, such as those from the code execution tool, can be fetched.